**Refunds of usage credits bought directly from Anthropic**

Usage credits, the pay-as-you-go funds for Claude Pro, Max, and Ultra plans, are refunded on four account events, provided that they were bought directly from Anthropic:

- You upgrade to Team in place.
- You move your personal account to an organization, for example with Bring what you can.
- You close the account with Start fresh.
- The account closes at a domain claim deadline.

Credits that have already been used are never refunded. Canceling a subscription or deleting an account doesn't qualify.